Raúl directs a small computational biology group. He switched a prepaid annual Claude Team plan to the scientists' discount mid-term, kept everyone on Standard seats, and now sees a credit balance that never shrinks. He wonders whether it is stuck.

The balance has nothing to pay for yet. On the Claude Team plan for scientists, Standard seats are $0 per user per month, so an all-Standard workspace gets $0 monthly invoices. The credit from the unused prepaid annual term stays on the workspace's billing account until a charge is generated. Adding Premium seats is one way that happens: if Raúl adds a Premium seat at $15 per user per month for a student running long analyses, the resulting monthly invoices will draw on the credit automatically. The credit is not refunded to the original payment method.